**We have an AWS spend commitment to burn down. Does Claude usage still count once we switch from Amazon Bedrock to Claude Platform on AWS?**

AWS commitment retirement stays the same after the switch, and AWS remains the party that invoices you. The billing channel is what changes: Bedrock bills as a native AWS service, while Claude Platform on AWS bills through AWS Marketplace.

Pricing agreements need separate attention. Negotiated discounts and AWS Marketplace private offers don't transfer automatically between Bedrock and Claude Platform on AWS, so don't assume that a deal on one platform covers the other. Work with your Anthropic account representative to set up commercial terms for Claude Platform on AWS.